Checking the status of a job, triaging quality issues, pulling a report or getting an instant translation are tasks where someone may want a fast answer or a bulk action while staying in an AI assistant. Localization managers, project managers and engineers with that need, provided they are already working in the Smartling translation management platform, are the audience that the Claude marketplace listing names for the Smartling plugin.